**The `examples/` directory in anthropic-sdk-python**

`examples/` holds the example code of the Anthropic Python SDK, and each example in it is a runnable script that works against a real backend. The repository's CLAUDE.md sets four rules for these scripts. They use current model IDs, read their configuration from the environment, stay on public API, and leave out debug prints and workarounds.